# Troubleshooting: Mismatched Expectations of the MCP Enterprise Interest Group

The Enterprise Interest Group (Enterprise IG) documents gaps that enterprises meet when running Model Context Protocol (MCP) in production. The situations below come from expecting something the group does not do.

**"I asked how to get started with MCP and was told it was off topic."**
Introductory topics, onboarding and general MCP support fall outside the group's scope. It concentrates on the challenges of enterprise deployment.

**"I proposed a change to the auth protocol and the group would not take it up."**
The Enterprise IG avoids direct overlap with the Authorization IG's specification work and does not propose auth protocol changes. Restate the idea as a requirement, for example a need around identity provider (IdP) integration, On-Behalf-Of (OBO) flows or Rich Authorization Requests (RAR). The Enterprise IG collects such requirements and feeds them to the Authorization IG.

**"I wanted a protocol-level mitigation for tool poisoning."**
Both the Enterprise IG and the Security IG care about tool poisoning, runtime security and credential management, but they divide the work. Threat models and protocol-level mitigations are the Security IG's focus. The Enterprise IG looks at the organizational and governance side of those same topics.

**"The group documented my requirement, but nobody is obliged to follow it."**
This is expected. Because it is an Interest Group, the Enterprise IG issues no binding deliverables. Its use cases, its problem statements and its functional and non-functional requirements are all non-binding input for other groups.